**When Claude sends a server's origin instead of its published resource**

A connector's authorization server may receive a Claude-issued assertion that names only the origin of the MCP server's URL. That happens when the server's Protected Resource Metadata couldn't be fetched, or when its `resource` value contains a query or refers to a different server. An origin that the developer hasn't published doesn't pass the Resource check. In the normal case, Claude uses the value from the metadata. Either way it travels in the `resource` claim, which says which MCP server the access token is for under Enterprise Managed Auth, a feature of Claude Team and Enterprise plans.